Media and output are neighboring items in a Claude API cost profile drawn from the application's code. Media looks at the input side: whether images, PDFs or large files enter the context at full size. Output looks at the response side: how long the visible responses are and what value `max_tokens` is set to. All of this is answered by examining the request-building code, which serves as an estimate when Usage and Cost Analytics API reports are unavailable and as a structural supplement when they exist.